# Pull request review: a console tool on the Anthropic C# SDK

**Summary of the change.** The author created a project with `dotnet new console -n ClaudeQuickstart`, moved into the new directory, ran `dotnet add package Anthropic`, and replaced `Program.cs` with the following:

```csharp
using Anthropic;
using Anthropic.Models.Messages;

var client = new AnthropicClient();

var message = await client.Messages.Create(new MessageCreateParams
{
    Model = Model.ClaudeOpus5_6,
    MaxTokens = 1000,
    Messages =
    [
        new UserMessageParam
        {
            Content = "Explain what a sourdough starter is.",
        },
    ],
});

foreach (var block in message.Content)
{
    if (block.TryPickText(out var textBlock))
    {
        Console.WriteLine(textBlock.Text);
    }
}
```

**Comment on the package and namespaces.** The package name is simply `Anthropic`. The two `using` lines, `Anthropic` and `Anthropic.Models.Messages`, are the ones that a first Claude API call in C# uses.

**Comment on the request.** `new AnthropicClient()` takes no arguments here, and `client.Messages.Create` is correctly awaited. All request settings sit in one `MessageCreateParams` object: the model constant `Model.ClaudeOpus5_6`, `MaxTokens` set to 1000, and a `Messages` collection. The user's turn is a `UserMessageParam` whose `Content` is the prompt string.

**Comment on the output loop.** The reply's `Content` holds content blocks, and the loop visits each of them. `block.TryPickText(out var textBlock)` returns true for a text block and fills in `textBlock`, so `textBlock.Text` is read only inside the `if`. That guard should stay in place through any later refactoring.

**How to verify.** Sign in with `ant auth login` from the `ant` CLI or export `ANTHROPIC_API_KEY`, then execute `dotnet run` in the project directory. Claude's answer prints to the console.

**Verdict.** Approved.